**`messages` with three entries: Ring 1's second request in Python**

`messages` grows from one entry to three when Ring 1, the single-call program in Anthropic's "Build a tool-using agent" tutorial, returns its tool result to the Claude API. The original user request leads, Claude's earlier response follows under the `assistant` role, and a `user` message wrapping the `tool_result` block comes last.

```python
messages=[
    {"role": "user", "content": "Schedule a 30-minute sync with alice@example.com and bob@example.com on Monday, March 30, 2026 at 10am."},
    {"role": "assistant", "content": response.content},
    {"role": "user", "content": [{"type": "tool_result", "tool_use_id": tool_use.id, "content": json.dumps(result)}]},
]
```

`tool_use` is the call found in `response.content`, and `result` is the tool's output.